Ingrid's retail company uses Claude Platform on AWS. She found a colleague's snippet for listing telemetry destinations, but it points at `api.anthropic.com` with a bearer key, while her shell holds AWS credentials.

On Claude Platform on AWS, the beta List Telemetry Destinations endpoint is reached at a regional host with a request signed by AWS SigV4, AWS's request-signing scheme, which curl applies through `--aws-sigv4`:

```bash
curl https://aws-external-anthropic.$AWS_REGION.api.aws/v1/organizations/telemetry_destinations \
    -H 'anthropic-version: 2026-10-21' \
    --aws-sigv4 "aws:amz:$AWS_REGION:aws-external-anthropic" \
    --user "$AWS_ACCESS_KEY_ID:$AWS_SECRET_ACCESS_KEY" \
    -H "x-amz-security-token: $AWS_SESSION_TOKEN" \
    -H "anthropic-workspace-id: $ANTHROPIC_AWS_WORKSPACE_ID"
```

The region appears in both the hostname and the signing string. The access key and secret go in `--user`, the session token goes in `x-amz-security-token`, and the `anthropic-workspace-id` header carries her workspace ID from `ANTHROPIC_AWS_WORKSPACE_ID`.